**Users who work from a phone, tablet, or browser**

An executive who uses Claude mainly on a tablet depends on the Claude mobile apps, and someone who works in a browser tab depends on claude.ai. Both lose that way of working if their organization moves them to Claude on a third-party provider such as Amazon Bedrock, because that deployment, called Claude Desktop on 3P, offers neither one. During migration planning, admins identify these users and choose whether to leave them on Claude Enterprise seats.